The allow button on a household-budget app's final connection page works, but the button beside it for saying no was wired only to close the tab. A new user who changes her mind there leaves Claude without an answer.

That page is the permission screen: where a person allows an OAuth client, such as Claude, and sees which client is asking. In sign-up from a connector, part of the signing in with Claude beta, a decline there is reported with a redirect. The app's authorization server takes the `redirect_uri` and `state` from the authorization request that Claude sent and adds `error=access_denied`.

Any redirect after the screen's form uses status 302 or 303, because a 307 sends the form's contents to the client. If Claude's request was saved more than 30 minutes earlier, the server skips the redirect and asks her to connect again from Claude.